**Briefing for Sales Managers: Deals and Planning in the ActiveCampaign Plugin for Claude**

**What it is.** The Claude marketplace lists an ActiveCampaign plugin that offers marketing automation, CRM (customer relationship management) and email marketing powered by ActiveCampaign. According to the listing, deals can be managed from Claude along with contacts, campaigns and automations, and AI-powered marketing insights are available there too.

**Managing the CRM.** The `deals-crm` component handles the sales CRM in ActiveCampaign. Its scope takes in deals, pipelines, stages, deal notes, owner assignment and custom objects. A pipeline is the sequence of stages through which deals move. Listed uses of `deals-crm` include creating a deal, updating one, and building or reorganizing a pipeline.

**Reviewing the pipeline.** For an overview there is a slash command, `/deal-pipeline-review`. It reviews how the deal pipeline is structured and brings up three views:

- deals grouped by stage,
- the top deals by value,
- deals that are likely stuck.

**Planning ahead.** Multi-step marketing plans come from `marketing-planner`, which bases them on real ActiveCampaign account data. The listing gives three examples of format: 30/60/90-day plans, quarterly calendars and launch plans. One limit applies. The listing marks `marketing-planner` as "Read-only — produces plans, doesn't execute," so a quarterly calendar that it writes remains a plan and is not carried out by that component.